**Forwarding untrusted user text to a Managed Agents session**

An application that passes its end users' text into Claude Managed Agents, whether through `user.message` events or the description of a `user.define_outcome` event, lends that text the developer's standing. The server-side evaluation of the `auto` permission policy takes it as the developer's intent, so it may tip a tool call into being allowed. For any tool such a user should not trigger unreviewed, require approval by setting its policy to `always_ask`:

```json
"permission_policy": { "type": "always_ask" }
```